**Q: I created my app in Zoom Marketplace, but I can't find it anywhere inside Team Chat. Did I miss a setting?**

Most likely the Team Chat surface is not enabled, which is the cause the Team Chat troubleshooting guide in the partner-built Zoom plugin (anthropics/knowledge-work-plugins) gives for an app not appearing in Team Chat. The surface setting lives under the app's Features in Zoom Marketplace.

The guide's fix takes four steps:

1. Go to Zoom Marketplace → Your App → Features → Surface.
2. Check **Team Chat**.
3. Configure the Home URL and the Domain Allow List.
4. Save the changes.